**Seeing a real prompt for Claude Opus 5.5 before drafting one**

While drafting a prompt for an application built on Claude Opus 5.5, a developer may be curious how the same model is prompted on claude.ai and in the Claude apps. There is no need to guess from chat transcripts, because that text is published. It appears as the Claude Opus 5.5 system prompt, readable at https://platform.claude.com/docs/en/release-notes/system-prompts/claude-opus-5-5 among the Claude Platform release notes.